**Reference: the files behind oncall-kit setup**

The `oncall-setup` skill in Anthropic's oncall-kit repository stores its output as files, and Claude is told to inspect those same files to work out which of five phases comes next.

**`STACK.md`.** Written in Phase 0 (Discover) from `templates/STACK.md`, this file has one line per capability mapped to a concrete connection, along with probe results and gaps. To fill it, Claude lists every tool or connection in the session and tests each read-only: one dashboard listing, one trivial log query, the last 5 pages or incidents, and a read of CODEOWNERS. It notes successes, 403 responses and missing tools. If the file is absent, the current phase is 0.

**Draft reference files.** Phase 1 (Mine) produces one per failure class, following the worked example `skills/triage/references/test-failures.md`. Each contains symptoms, first checks generalized from the queries humans ran, a correlation table of the form "if you see X and Y, it means Z", known-cause pointers into `lessons.md` and escalation hints. No mined row may lack provenance, such as `(seen 3×: INC-nnn, INC-nnn, INC-nnn)` or `(seen 1×, unverified)`. When `STACK.md` exists but these drafts do not, the phase is 1.

**`lessons.md`.** Also seeded in Phase 1, from `templates/lessons.md`, it opens with a Status banner and holds one entry for each distinct resolved incident, newest first. Entries use the incident, investigation or GOTCHA format.

**`ONCALL.md`.** Once drafts exist, unfilled `{{...}}` policy blanks in this file indicate Phase 2 (Interview).

**`eval/replay-results.md`.** A complete `ONCALL.md` without this file indicates Phase 3 (Validate). After the replay has passed, and while routines are not yet installed, the phase is 4 (Install).